When a machine stops, the first record of the failure should hold what the technician reported and no conclusion about why it happened. That rule governs Step 1 of breakdown-diagnosis, a skill in the Claude for Manufacturing plugin from Anthropic. It reads: "Take their words; do not translate a symptom into a cause at capture." Alongside the symptom, Claude is told to note which asset failed, when it went down, and whatever fault codes appear on the machine.